The lesson-booking MCP server at a surf school demands its existing secret in the `Authorization` header. The developer also wants proof of which agent is calling, but both values seem to need the same header.

Self-hosted Claude Managed Agents has a field for this. The `auth` field would send the server-signed agent token in place of the vault credential, the secret stored in a vault. `agent_token_header`, used instead of `auth`, sends both:

```yaml
mcp_servers:
  - type: url
    name: tickets
    url: https://mcp-gateway.example.com/tickets
    agent_token_header:
      audience: https://mcp-gateway.example.com
```

`Authorization` keeps carrying the vault credential, exactly as for an entry with neither field. The agent token arrives in a separate `Agent-Identity-Token` header. It has no `Bearer` prefix, so the booking server reads that header's value as the token itself.